**Q: If a workspace admin approved the request, can our setup endpoint accept any issuer URL?**

No. Approval isn't enough in express admin setup for Enterprise Managed Auth (Claude connectors, Team and Enterprise plans). On every call, confirm that:

- the token carries `ema_issuer:manage`
- the approver administers the workspace
- no other customer's workspace has registered the issuer
- the issuer passes your admin settings checks

Accept two kinds of issuer. One is a Claude issuer URL: `https`, the exact host `identity.anthropic.com`, and the path `/issuers/<issuer-id>`. The other, when the workspace has single sign-on set up, is the issuer URL of the identity provider account it signs in through. Refuse every other issuer, even with an administrator's approval.